Switching the inference provider for Claude Desktop on 3P in the Enterprise Admin Console wipes the model settings that were there. After moving to Claude Models on Google Cloud (Anthropic managed), an admin therefore re-enters the ones still wanted and revises permission policies that select models, and this holds for every authentication method, helper script included. Unless a helper script supplies the credentials, the admin also has to list one or more full model IDs, for example `claude-sonnet-5-5`. The entries go under **Models** on the console's Connection page.